**My plan was to turn on `web_search` in the toolset config so my Bedrock-hosted Claude agent can look things up online. A teammate says that won't fly. Who's right, and what would we do instead?**

Your teammate is right. The built-in web search tool of Claude Managed Agents, `web_search`, is not available on Amazon Bedrock, where Managed Agents is in beta for all models. The route to web search on Bedrock goes through AWS: an agent can use AWS's Web Search Tool through Amazon Bedrock AgentCore Gateway. The built-in web fetch tool, `web_fetch`, which retrieves content from a URL, is also unavailable on Bedrock, so check whether your design depends on that one as well.